**Once my embedded Zoom app leaves the meeting, cleanup is done, isn't it?**

Leaving is only part of it. For a Meeting SDK Web Component View app, the Zoom plugin's runbook says to leave the meeting and also release SDK resources cleanly. It then asks you to remove listeners and subscriptions during component or app teardown. The same step, which the runbook titles "Confirm Cleanup + Upgrade Posture", covers upgrades too: re-check the quarterly version enforcement windows before release updates. You'll find the runbook in the Zoom plugin for Claude, under `partner-built/zoom-plugin` in Anthropic's `knowledge-work-plugins` GitHub repository.